**Workflows for existing tools without custom development**

Teams can get Claude workflows for the tools they already rely on right away, and without any custom development, according to Anthropic. The route runs through an admin, who takes skills (repeatable workflows taught to Claude) that partners have built and provisions them for the entire organization. Those partner skills come from the Claude skills directory, announced on December 18, 2025 and found at claude.com/connectors.